**Can I guarantee that Claude's report reaches my app before it goes back to waiting on another async call?**

No. The Claude API gives you two measures that improve the odds. One is a tool that lets Claude send the user a message. The other is answering each `wait` call with the recommended text, such as `A result arrived.` Both make it more likely that your application receives Claude's reply or report, but neither forces it. Claude can still write text and then call `wait`, and on some models that text can arrive as a `thinking` block that is empty at the default `thinking.display`.

The model matters too. The recommended wait-answer text helps less on Claude Fable 5 than it does on the other models.